The Identify stage of m5-onboard, a skill in Anthropic's cwc-makers plugin for provisioning M5Stack devices, happens inside `detect.py` alongside port discovery. The script reads the factory-test partition signature and/or scans I2C once the UIFlow firmware is on the device, then cross-references `references/hardware_signatures.md` to suggest a firmware variant such as Basic-16MB, Core2, CoreS3 or Cardputer-Adv. No separate `detect.py --identify` flag exists. The user's choice of variant is made through `onboard.py --variant`.